Moving around Canopy without a mouse starts with G: following it with B opens the Board, L the Backlog, R the Roadmap and S the Settings. Anywhere in the app, / focuses the filter input, Cmd+[ toggles the sidebar, Cmd+K opens search, and C creates an issue as long as the cursor is not in an input. The ? key brings up the full list in a modal. That list is the keyboard shortcuts reference in `prompts/canopy/BUILD_PLAN.md`, the JIRA-like app's specification in Anthropic's archived anthropics/riv2025-long-horizon-coding-agent-demo repository.